Pressing a stop button that is wired to a Claude Managed Agents session does nothing if every thread has already paused at the session's budget cap. The request goes through with no error, the session stays as it was, and the event list shows no trace of it. This accept-and-ignore handling applies to `user.interrupt` while the session is paused at its budget.